**Where `api.hubapi.com` and the private app token go**

Two values connect Claude Tag to HubSpot: the host `api.hubapi.com` and a private app token issued by HubSpot. The host is already filled in as a preset, in the field labeled "Allowed websites". The admin supplies the token, entering it under "Claude's private app token". Both fields belong to the connect form of the Claude Tag HubSpot connector, which the **Connect** button saves.